Inside a container, a WSL distribution, or a minimal server image, trying to open a Claude Code deep link (a `claude-cli://` URL that launches a terminal session) may end with the shell saying that `xdg-open` is not found:

```bash
xdg-open "claude-cli://open?repo=acme/payments&q=review%20open%20PRs"
```

These Linux environments frequently omit the package that supplies the command. That package is `xdg-utils`; add it through the distribution's package manager, such as with `sudo apt install xdg-utils`, and try again. A system with no desktop environment may still open nothing afterward.